**`client.beta.sessions.events.stream` with `event_deltas` (Python SDK)**

`client.beta.sessions.events.stream` opens the session-level event stream in Claude Managed Agents (beta). Passing `event_deltas=["agent.message"]` opts that connection in to previews, meaning incremental response text delivered during generation. The call is a context manager, and the `user.message` is sent from inside the block, once the stream is open.

```python
with client.beta.sessions.events.stream(
    session.id, event_deltas=["agent.message"]
) as stream:
    client.beta.sessions.events.send(
        session.id,
        events=[
            {
                "type": "user.message",
                "content": [
                    {"type": "text", "text": "Describe the repo in one sentence."}
                ],
            },
        ],
    )
```